**How do I teach Claude Code our API conventions and our deploy checklist without pasting them in each time?**

Write them as Skills. In Claude Code, Skills give Claude domain expertise and reusable workflows, which matches both of your cases. A skill is a markdown file containing knowledge, workflows or instructions. Your API style guide can be a reference skill that Claude loads automatically when it is relevant, and your checklist can be a workflow you trigger with a command such as `/deploy`.

By default, only names and descriptions load at session start, and the full content loads on use. Write clear descriptions, because vague or overlapping ones can make Claude load the wrong skill or miss a useful one. For a skill with side effects, such as a deploy, set `disable-model-invocation: true` so it runs only when you name it.